**`sshHostAllowlist` right after Claude Desktop launches**

`sshHostAllowlist` restricts the hosts that Claude Desktop's SSH sessions may use, but a list kept only in server-managed settings leaves a gap. After each launch, until Desktop has fetched those settings, it can allow any host unless the computer has its own list. Claude Desktop v4.16336.0 or later also checks hosts against a copy of the server-managed list saved from an earlier fetch, if it has one under 30 days old. That copy isn't dependable, because users can delete or edit it, so keep a list on the computer.